A robotics startup has a Python error handler that switches on `error.type`. Every 503 met while fetching records of sessions run on staff laptops lands in one retry branch, though some never clear.

Those requests go to the Compliance API local session endpoints (local sessions run on users' machines), whose four 503 bodies all carry the type `overloaded_error`. Most Compliance API errors should be matched on status and type, because messages might be reworded. This is one of the few cases where the message text separates the conditions:

```python
message = body["error"]["message"]
if "index is temporarily unavailable" in message:
    kind = "index"      # transient
elif "Captured content" in message:
    kind = "content"    # usually transient; persists if a customer-managed key is unusable
elif "retention overrides" in message:
    kind = "retention"  # can persist for an extended period
elif "tags of one or more sessions" in message:
    kind = "tags"       # wait at least retry-after seconds
```